An HTTP 403 from a request to remove an organization member in the Claude API can correspond to either of two endpoint-specific codes, so the status alone does not tell them apart. Reading `error.details.error_code` in the response body does. For the Remove User endpoint, the two codes paired with status 403 are `api_key_requester_unconfirmed` and `sandbox_egress_restricted`.